The Google Sheets version of Anthropic's prompt engineering tutorial is available at https://docs.google.com/spreadsheets/d/19jzLgRruG9kjUQNKtCg1ZjdD6l6weA6qRXG5zLIAhC8. It is an interactive spreadsheet and the lighter-weight form of the tutorial. Anthropic lists it beside the example-filled GitHub tutorial, `anthropics/prompt-eng-interactive-tutorial`, as a place where interactive learners can begin studying how to prompt Claude.